**Which chat projects see activity**

At a marketing agency, each client account has its own chat project, and the operations lead suspects that several of them sit idle. Before the weekly planning call she would like to see activity split by project for a typical weekday.

The Claude API's organization Analytics API answers this through Get Chat Project Usage:

```
GET /v1/organizations/analytics/apps/chat/projects
```

The path runs through `apps/chat` before `projects`, which makes it longer than the paths of neighbouring endpoints such as `/v1/organizations/analytics/skills`. A request returns per-project activity for a given day, which is the breakdown she wants. Pagination is cursor-based: the projects come back in pages, and she follows the cursor from one page to the next to collect them all. Since each request covers one day, comparing a Monday with a Thursday takes separate requests for each date.